**Q: ICD-10 Codes Connector for Claude: separate search tools for diagnoses and procedures, correct? What's the full tool list?**

Correct. The ICD-10 Codes Connector, which gives Claude the ICD-10-CM (diagnosis) and ICD-10-PCS (procedure) code sets, provides nine tools, and four of them are searches split that way. The diagnosis pair is `search_diagnosis_by_code` and `search_diagnosis_by_description`. The procedure pair is `search_procedure_by_code` and `search_procedure_by_description`.

The other five tools are `get_hierarchy`, `get_by_category`, `get_by_body_system`, `lookup_code` and `validate_code`. All nine names appear on the ICD-10 Codes plugin listing in the Claude marketplace.